# How to Run the Prerequisite Check Before Choosing Groups in Claude Enterprise

Structure & Identity, the choice of a group structure, is the first decision in a Claude Enterprise deployment. It is also the decision that takes the most work to change later. Confirm six prerequisites before you make it. Four are must-dos, and two can run in parallel.

**Must-dos**

1. **Assign at least two Owners.** Do this before you configure single sign-on. It is your lockout insurance, because a misconfigured group sync could otherwise shut your team out of the settings that would fix it. If you don't use role mappings from your identity provider (IdP), assign these members by name, not through a group. If you do use mappings, put them in the group mapped to Owner before saving.
2. **Configure the IdP connection and enforce single sign-on.** This blocks group setup until it is done.
3. **Set up the provisioning app in the identity provider.** This also blocks group setup.
4. **Verify your domain and turn claiming on.** This is the third blocker. It comes last among the must-dos, and claiming cannot be reversed.

**Parallel items**

5. **Agree on a naming convention for your Claude groups.** Agreement is easy before groups exist, and a later rename just needs a resync.
6. **Identify the billing owner.** That person is needed for the contract and for the spend decisions, and naming them can wait until the spend decisions come up.

Your identity team may already have much of this in place for other systems. For each open item, record who owns getting it done.